**Q: "What If the Stress-Tester Built This" plugin: just one skill inside, right?**

Yes. The Claude marketplace listing for "What If the Stress-Tester Built This," a plugin by Lex from SigmaStudioz, shows a single item under "What's included," and it is labeled as a skill. The skill is named `what-if-the-stress-tester-built-this`. Its description says to use it "for pre-launch reviews of changes that can repeat an irreversible action during an outage." That wording sets the timing, which is before launch, and the kind of change, which is one where an action that cannot be undone might run again while an outage is under way.